Sunset Boulevard, a presentation theme in Anthropic's theme-factory skill, assigns accent roles to two of its four colors. Burnt Orange (`#e76f51`) is the primary accent color. Coral (`#f4a261`) comes second and is labeled the "secondary warm accent." Both assignments appear in the theme's file in the anthropics/skills repository on GitHub.